**When an Apollo email mentions a prospect's recent news or hiring, does Claude go out and fetch that information itself?**

Not in the setup Apollo described. External tools pull the signals, and Claude's job is signal aggregation: combining data from Apollo's database with external signals such as recent news, company events and hiring patterns. The resulting messages reference timely, relevant information about each prospect. Tyler Phillips, AI Product Lead at Apollo, explained in Anthropic's customer story about the sales engagement platform: "We use external tools to pull signals and our internal data, then Claude aggregates them to generate messages in your tone and voice, relevant to the target persona." He added, "It functions as our intelligent aggregation model."